Task 4 (Chart Generation) of Anthropic's initiating-coverage skill, in the financial-services repository, requires two kinds of external market data beyond what the earlier tasks produce. Historical stock price data, from sources such as Yahoo Finance or Bloomberg, supports chart 01. Historical valuation multiples support chart 34, a historical trend chart. The skill's input checklist asks whether external market data sources can be accessed before the task starts.